**Q: Surely the unlink endpoint on the Claude API takes a connection ID, so I can remove just one link?**

It doesn't work per connection. A connection is the record tying a customer's Claude organization to their user profile in your organization, and `POST /v1/user_profiles/{id}/unlink` ends every connection of your app on that profile. That matches what a revocation request does when it sends `user_profile_id`.

To end exactly one Linked billing connection, send a revocation request to `https://auth.claude.com/v1/oauth/revoke` with the `connection_id` (`ocon_…`) and your app's client authentication. That route can end one connection or all of your app's connections on a profile. Both routes are part of Claude Platform OAuth, a beta that can change and might not suit production use.